Franchise owners use a staff-scheduling agent in which an everyday Claude model builds rosters and asks a stronger model for help on tricky weeks. A "why this schedule?" panel prints that help word for word. The developer wants Claude Fable 5.2 as the helper while leaving the roster model alone.

The advisor tool, which is in beta, allows this. The roster model is the executor and the helper is the advisor. Every executor model accepts Claude Fable 5.2 as its advisor, so the developer keeps the executor and sets `model` in the advisor tool definition to `claude-fable-5-2`. That change is an edit to `tools`, so it belongs in new conversations.

The panel needs attention before launch. A Claude Fable 5.2 advisor returns its advice encrypted, which affects any code that reads the advice text. The developer should review the advisor tool's result variants and revise the panel code.